Code that parses the result of archiving a Claude Managed Agents memory store on Amazon Bedrock can use the example 200 response as a guide to its keys. They are `id`, `archived_at`, `backend`, `created_at`, `created_by`, `description`, `metadata`, `name`, `resource_arn`, `type` and `updated_at`, with `type` set to `"memory_store"`. Together they describe the store, a named container that holds agent memories. This is the memory store object returned by the beta Archive a Memory Store endpoint, `POST /anthropic/v1/memory_stores/{memory_store_id}/archive`.